To hand a spreadsheet task to an agent through Claude, a user says what is needed in plain language and identifies the Google Sheets file, either by its URL or by its ID. An agent is then launched on that file. It begins with an inspection of the spreadsheet, moves on to planning the steps, does the work and returns the result. This is the workflow of the Autosheet plugin from the Claude marketplace.